**I'm new to this. If I add the Grafana plugin to Claude, what does it offer for dashboards and for organizing or capturing them?**

The Grafana MCP Server, a plugin in the Claude marketplace on claude.com, lists several tools in that area. For dashboards, it has `get_dashboard_by_uid` and `get_dashboard_panel_queries`, named for fetching a dashboard by its UID and for fetching the queries of a dashboard's panels. Folders are covered by `create_folder`. Snapshots have a pair of tools, `create_snapshot` and `delete_snapshot`, one for making a snapshot and one for removing it. Dashboards are the first item in the plugin's description, which presents it as an MCP server giving access to Grafana dashboards, datasources, alerting, and more.